**First advisor call at turn 7 or beyond: be careful with reminders**

Logs showing that your executor model normally waits until turn 7 or later to consult the advisor are a warning sign. On workloads like that, Anthropic's tests of Claude's beta advisor tool found a 3 to 4 percentage-point decline in task performance correlated with a reminder delivered at turn 2. The hazard is displacement: the executor asks the stronger model for guidance while it still lacks the problem details and context, instead of asking later when it has them. That early reminder is the mid-conversation nudge.